A cloud infrastructure engineer is scripting the whole life of her organization's external key settings: adding one, seeing all of them, inspecting one and removing one that is no longer needed.

The Claude API calls each of these records an external key config and manages them under `/v1/organizations/external_keys`:

```
POST   /v1/organizations/external_keys
GET    /v1/organizations/external_keys
GET    /v1/organizations/external_keys/{external_key_id}
DELETE /v1/organizations/external_keys/{external_key_id}
```

The POST request creates an external key config owned by the caller's organization. The GET on the bare path lists the configs in the caller's organization. Adding an ID to the path, in place of `{external_key_id}`, targets a single config: GET retrieves it and DELETE deletes it. These four calls cover the steps in her script.